A supervising attorney who wants students to ask new clients the right questions does not begin from a blank page when the practice area has generic defaults. Claude is instructed to present those defaults, shared with the `client-intake` skill, and to record the supervisor's additions, removals and rewordings. It also collects red flags for students to watch for and the criteria that divide cases the clinic accepts from cases it refers elsewhere. This happens in the intake step of `/legal-clinic:build-guide`, part of the legal-clinic plugin in the GitHub repository anthropics/claude-for-legal.